**What it takes to create or cancel a dream on Google Cloud**

Creating, archiving or canceling a dream on Claude Models on Google Cloud (Anthropic managed) involves two separate requirements. First, access must be requested, since Dreams is in research preview. Second, the caller needs the right IAM permission: `POST /v1/dreams` takes `dreams.create`, `POST /v1/dreams/{dream_id}/archive` takes `dreams.archive`, and `POST /v1/dreams/{dream_id}/cancel` takes `dreams.cancel`. Those three come with `roles/claude.user` and `roles/claude.admin`. For viewing alone, `roles/claude.viewer` suffices, because it shares `dreams.get` and `dreams.list` with the other two roles.